To stop `send_email` from firing without approval in a Go agent on the Claude API's beta tool runner, make the tool's own handler ask first and return a "user declined" result on a no. Answering the call from the surrounding loop is not available as a way to deny it. The method that might look suitable, `AppendMessages`, does not take over the turn, and Go provides no substitute.